Adding a tool to the storefront MCP server does not by itself give it to the hosted shopping agent of Anthropic's commerce-agents repository, because someone must first enable it in the Managed Agents manifest. Provenance and caps are enforced on the server side no matter which policy the manifest chooses. As the manifest stands, a read goes through unconfirmed and a write pauses the session, a setting named `always_ask`. The rule that blocks tools not yet enabled is the deny-by-default behavior of the MCP toolset.